**I export `MCP_CATALOG_PATH` in my profile. Now `mcp-inspector node build/index.js` is rejected, yet the same target runs with `--cli`. Bug?**

That difference is expected. `MCP_CATALOG_PATH` is the fallback for `--catalog`, the MCP Inspector's writable server list, and a catalog can't be combined with an ad-hoc target (a server command or URL named directly). The web client and TUI apply the variable regardless, so they reject the combination. The CLI honors it only when no ad-hoc target is given, so a shell that exports it can still run one-offs:

```bash
mcp-inspector --cli node build/index.js --method tools/list
```

Unset the variable for ad-hoc web or TUI sessions. It is read by web, CLI, TUI and `mcpdo` (the separate experimental connection client), and every client ignores it when `--config` is given.